A wine distributor's pipeline redeploys every night, so the developer expected a fresh connection credential to be picked up along the way. It never was. The pipeline upgrades the Anthropic Helm chart for an MCP tunnel on Claude Platform (research preview) with programmatic access, the mode in which a setup component authenticates through Workload Identity Federation and fetches the tunnel token.

On upgrades, that component stays idle unless forced with `--set setup.force=true`. Rotating the tunnel token therefore takes two actions: raise `tunnel.tokenVersion` in `values.yaml`, then upgrade with the force flag.

```bash
helm upgrade mcp-tunnel \
  oci://us-docker.pkg.dev/anthropic-public-registry/charts/mcp-tunnel \
  --version 2.1.0 \
  -n mcp-tunnel \
  -f values.yaml \
  --set setup.force=true
```

The forced run reuses the tunnel ID held in the `mcp-tunnel` Secret and does not create another tunnel.